**Late result: required ID, optional `status`**

A late result is how an application delivers the output of an async tool call on the Claude Messages API, meaning a call whose first `tool_result` had `status: "running"`. It is a new `tool_result` block in your next `user` message, and its `tool_use_id` repeats the ID of the original call. When the late result is final, `status` may be omitted:

```json
{
  "type": "tool_result",
  "tool_use_id": "toolu_01",
  "content": "Job 12 finished: 227 of 228 tests passed. FAILED test_login"
}
```